**Q: How does Claude Code handle 429s that have nothing to do with my usage limit? And can I get more than 15 retries?**

Both changed in Claude Code 2.1.199. For subscribers, transient server rate-limit errors, which are 429 responses unrelated to your usage limit, began to be retried automatically with backoff instead of failing the turn.

For more attempts, look at `CLAUDE_CODE_RETRY_WATCHDOG`. As of 2.1.199 it does two things: it raises the default retry count for non-capacity transient errors to 300, and it lifts the cap of 15 on `CLAUDE_CODE_MAX_RETRIES`. Note the scope of the 300 figure: it applies to non-capacity transient errors.